Having cloned a sample project that lets Claude browse the web, a computer science student opens the folder and cannot tell which file to read first. The Browser Toolset Quickstart in anthropics/claude-quickstarts has three pairs of files, each with a Python and a TypeScript version.

The place to start is `run.py` or `run.ts`, which builds the example driver, hands it to the tool runner and prints the model's messages. Next, `exercise.py` or `exercise.ts` drives the same toolset without a model: it sends the calls a model would send against a local page and prints what the model would see. Finally, `cdp_browser.py` or `cdp-browser.ts` is the example driver itself, a subclass of the SDK's abstract browser toolset that runs one Chromium tab over the raw Chrome DevTools Protocol.